An agent that rebalances e-scooters across a city runs as a Go service and lets Claude call tools for battery levels and locations. Logged requests look logically the same from step to step, but reuse of the earlier conversation succeeds only sporadically.

Claude prompt caching compares prompts exactly, not by meaning. A hit requires 100 percent identical segments, covering all text and images up to and including the block marked with cache control. That strictness reaches into `tool_use` content blocks, the blocks in which Claude's tool calls are recorded and sent back. Some languages, Go and Swift among them, randomize key order during JSON conversion, so the same tool call can be serialized differently on the next request and break the cache.

The remedy is to make the service emit the keys in `tool_use` blocks in a stable order on every request.